An advisor's statement that nothing is connected does not settle whether portfolio analytics run; the presence of the platform's tools does. Claude checks for them regardless. Finding them, it runs the analytics as part of the meeting prep rather than offering to, pausing for the advisor's agreement when a new portfolio has to be saved. Finding none, it leaves the analytics out altogether, so the document shows neither "pending" nor a gap line and is otherwise unaffected. The `/pre-meeting` skill in Anthropic's Claude for Financial Advisors plugin applies this to platforms such as BlackRock Advisor Center.